**`container_upload` blocks for several files**

A `container_upload` block holds the file ID that the Files API returns for an uploaded file. To give the Messages API's code execution tool several files, a program can add one such block for each file, in the same message as its question. Meridian, a fictional engineering consultancy, does this for its 12 CSV files of pump station flow readings. The files are then loaded onto the container on Anthropic's side, where Claude's Python code can open them.